A site reliability engineer called her Claude Code plugin `Deploy_Helper` while prototyping and planned to rebrand it later with something friendlier. Validation now gives her a warning about the name.

`claude plugin validate` warns on any name that isn't kebab-case, meaning lowercase words joined by hyphens, such as `deploy-helper`. She should fix it before the first release and then leave it alone. Users install, enable and configure a plugin by `name@marketplace`, where the marketplace is the catalog that lists it, so the name has to be treated as permanent.

The friendly wording belongs in a different field. Setting `displayName` in `plugin.json` gives the label users see, so she can present a readable title there while the kebab-case identifier stays fixed.